# Worked Example: Caching a Zoom S2S OAuth Token in Redis

Consider an integration that calls Zoom's API through the S2S OAuth flow. According to the oauth skill of the partner-built Zoom plugin in Anthropic's knowledge-work-plugins repository, this flow and the Chatbot flow provide a 1-hour access token and no refresh token. The integration therefore has to request a new token before expiration. The skill's recommended strategy is "Cache with TTL", meaning that the token is stored in Redis with a time to live that matches its expiration. Its example leaves the request arguments elided as `...`:

```javascript
const redis = require('redis');
const client = redis.createClient();

const getToken = async () => {
  // Check cache first
  let token = await client.get('zoom_access_token');
  
  if (!token) {
    // Request new token
    const response = await axios.post('https://zoom.us/oauth/token', ...);
    const { access_token, expires_in } = response.data;
    
    // Cache with TTL (10 second buffer before actual expiration)
    await client.setex('zoom_access_token', expires_in - 10, access_token);
    
    token = access_token;
  }
  
  return token;
};
```

On the first call, `client.get('zoom_access_token')` finds nothing. The function posts to `https://zoom.us/oauth/token`, takes `access_token` and `expires_in` from the response, and caches the token with a TTL of `expires_in - 10`.

Calls that follow find the cached value and return it without contacting the token endpoint. This is the behavior that the skill asks for: one token is shared across all requests, and a new token is not requested on every API call.

Ten seconds before the token actually expires, the Redis entry lapses. The next call misses the cache and fetches a replacement. The skill gives the purpose of this 10-second buffer as preventing race conditions.